`.claude/settings.json` is where allowed tools are configured, according to the "Permissions for Hooks" tip in the claude-automation-recommender skill (claude-code-setup plugin, anthropics/claude-plugins-official). The tools are listed in an `allow` array inside a `permissions` object. The skill's example for Claude Code permits Edit, Write, and two Bash patterns covering `npm test` and `git commit`:

```json
{
  "permissions": {
    "allow": ["Edit", "Write", "Bash(npm test:*)", "Bash(git commit:*)"]
  }
}
```